To keep her project's instructions for Claude Code tidy, Noor split one big CLAUDE.md into a dozen mid-sized files and pulled them in with @-imports. No single file is large, yet together they add up to a lot of text. After updating, she sees a startup notice about large instructions and can't find one oversized file to blame.

The notice is Claude Code's large CLAUDE.md startup notice, and its counting changed. Version 2.1.281 of September 23, 2026 improved it to also count instruction files together, so setups made of many mid-sized files and @-imports were caught. For Noor, that means the combined size of her instruction files matters, and checking each file alone won't explain the notice. She reviews all the imported files as a set when deciding what to trim.